`wait` appears in Claude's responses as a regular `tool_use` block whose `input` is an empty object. In the Messages API's async tools feature, supported by Claude Opus 4.8 and newer models, the call can share an assistant message with text that comes before it. This message from `claude-opus-5-6` follows a running result for a test run:

```json
{ "role": "assistant", "content": [
  { "type": "text", "text": "The tests are running." },
  { "type": "tool_use", "id": "toolu_02", "name": "wait", "input": {} }
] }
```

The application, not the API, does the waiting: it leaves `toolu_02` unanswered until the tests finish, and no request is open during that time.